`v1` always labels whichever change was made first, even when that change sits lower down in the plan's worklist. If the person decides to begin with the third item, that item's eval run is still `v1`, because numbering follows the sequence of changes rather than worklist position. Anthropic's single-agent-loop skill, in the GitHub repository anthropics/single-agent-loop-kit, sets this rule for naming eval variants.